**`Not reaching this session`, or `Disabled`, after Claude replies**

If the **Auto mode server** row in Claude Code's `/status` changes to `Disabled` or `Not reaching this session` once Claude has replied, the next step for the LLM gateway operator is to compare a logged request and its response on both sides of the gateway. Look also for a **Proxy** row in `/status`. A proxy that inspects HTTPS traffic can drop fields that auto mode's server-side checks need, so ask that proxy's owner to run the same comparison on both sides of the proxy.